**Q: Command to start the Claude Cookbook's ElevenLabs voice assistant?**

Run the Python script:

```
python stream_voice_assistant_websocket.py
```

This starts the complete voice assistant that accompanies the Claude Cookbook notebook "Low latency voice assistant with ElevenLabs". The assistant records from the microphone until you press Enter and transcribes the recording with ElevenLabs speech-to-text. It then streams Claude's reply with conversation history and speaks it through WebSocket-based text-to-speech. A custom audio queue provides gapless playback, and the script runs as a continuous conversation loop.